To learn how many tokens a Claude beta Messages API request consumed, along with its caching, tier, speed and region, a developer reads the usage object. Token totals come from `input_tokens` and `output_tokens`, the only two fields typed as non-nullable numbers. Caching appears in `cache_creation`, `cache_creation_input_tokens` and `cache_read_input_tokens`. Finer breakdowns sit in `iterations` and `output_tokens_details`. The remaining fields are `fallback_credit`, `inference_geo`, `server_tool_use`, `service_tier` and `speed`. All fields apart from the two totals can be null. The type holding these twelve fields is named `BetaUsage`.

```
input_tokens: number
output_tokens: number
```